`GIT_ASKPASS` does not help when Claude Code clones a plugin marketplace. Claude Code turns off git's prompts and askpass programs, the one named in that variable included, and it runs SSH in batch mode. Only credentials that git can obtain with no prompt and no askpass program will work. If git has to ask, the clone error contains one of these strings:

```text
fatal: Cannot prompt because user interactivity has been disabled
terminal prompts disabled
fatal: unable to get password from user
```